Nothing works on day one for a telecom engineer connecting the company's bucket to a network-ticket summarizer. Each setup call to the Claude Admin API errors out, and one complains that `inference_data_privacy` isn't a valid field.

These requests configure External Storage, the customer-owned storage of Enterprise Frontier Safeguards (beta). Three conditions make them fail:

- The organization doesn't yet have access to Enterprise Frontier Safeguards.
- The request omits the beta header.
- The request uses an access token that lacks the `org:admin` scope.

The `inference_data_privacy` message is a useful clue. The attach and detach requests return it, in place of the other error, when the beta header is missing, so she should add the header first. If that message still appears with access granted and the header sent, her Anthropic account team is the next stop.